# Worked example: a parameter that does not drive the model

An engineer using the `design-space-explore` skill in Anthropic's claude-for-manufacturing plugin wants design variants of a bracket. The skill records them in a variant manifest, the table that `trade-study-report` later consumes. The starting CAD document appears in the header as `base_model`, which when present carries three fields:

```yaml
base_model:
  document_ref: "fusion://Fairview/BracketUpper/v7"
  name: "Bracket, Upper, 4471"
  version: 7
```

Under the contract this base model is never modified. Variants are created as new documents or as clearly named configurations.

The parameters to vary go in `parameters_varied`, a required list in which every object states a name, a unit, a range, and a step or sampling strategy. One entry reads:

```yaml
  - { name: wall_thickness, unit: mm, range: [3.0, 5.0], step: 0.5 }
```

Asking to vary a parameter does not mean the model responds to it. The contract calls a real production model that is not properly parametric the single biggest practical risk in `design-space-explore`, and it requires the parametric check to run before generation, not after. The result has four fields:

```yaml
parametric_check:
  ran: true
  driving_parameters: ["wall_thickness", "rib_count", "fillet_radius"]
  requested_not_driving: ["hole_pattern"]
  external_references_present: false
```

Here the check found three driving parameters, and `hole_pattern` was not among them. It therefore lands in `requested_not_driving`, which the contract singles out as the field that matters. That field holds parameters the engineer asked to vary that are not actually driving dimensions in the model. The variants depending on `hole_pattern` could not be generated, and the manifest must say which parameter caused that instead of silently producing fewer rows.